An e-discovery vendor has 3,000 lengthy filings to summarize with Claude through the Claude API. The developer's script loops through them, waiting for each response before it sends the next request, and the progress bar barely moves.

The delay comes from the documents' length. For a long document with a large number of tokens, Claude might need up to a minute to generate a summary. If every filing took that full minute, a one-at-a-time loop would run for 50 hours.

For large collections, the remedy is to send API calls to Claude in parallel so that the summaries finish in a reasonable timeframe. The amount of parallelism has a ceiling: Anthropic's rate limits determine the maximum number of API calls that can be performed in parallel. The developer should consult those rate limits first, then set the script's number of simultaneous requests within them.